**Is there any benefit for end users in MCP banning spontaneous sampling and elicitation, or is it purely plumbing?**

MCP proposal SEP-2260 (created 2026-02-16) gives two reasons beyond simpler transports. The first is a clearer user experience. When sampling (a server asking for LLM assistance) or elicitation (a server asking for more user input) is tied to a client request, users understand that it happens because they initiated an action and not spontaneously.

The second is a reduced security surface. The client has context for the scope in which the requested information will be used, so it can make a better informed decision about whether to provide it. An `elicitation/create` request that arrives during a `tools/call`, for instance, can be judged against that tool call.